A refused certificate authority (CA) can occupy one of just two slots on an MCP tunnel in Claude Enterprise. If you need a new CA to satisfy setup, an Owner (Owner or Primary Owner) should revoke the refused one ahead of adding its successor, but only when no install is using it. To learn why the CA was turned down, look at the requirement named in the rest of the setup error `the CA that you supply is not usable`.